An organization that wants outside help deploying Claude company-wide can choose among 420 listed firms. They are presented as certified experts who can be brought in for an organization-wide rollout of Claude. The place to find them is the Service partners directory in the Claude marketplace, whose address is claude.com/marketplace/service-partners.